**Q: I'm reviewing Anthropic as a vendor for our legal department. Which certifications does it hold, and where can I see the other companies it uses to process data?**

In the CIO FAQ of its Claude for legal adoption roadmap, Anthropic states that it is ISO/IEC 42001:2023 certified for responsible AI management and SOC 2 Type II audited. Additional documentation is available at trust.anthropic.com.

The other companies you are asking about are called subprocessors. Anthropic publishes a current list of its subprocessors at the same address, trust.anthropic.com, and updates that list as it changes. One site therefore serves both parts of your review: the additional documentation and the current subprocessor list.